The pinned-version object is a form of the `agent` field used when creating a session (an agent instance within an environment) in Claude Managed Agents (beta). It has three keys: `type` set to `"agent"`, the agent's `id`, and a `version`.

```python
agent={"type": "agent", "id": agent.id, "version": 1}
```

Passing it, as in this Python SDK argument, gives exact control over which agent version the session runs and lets new versions be rolled out in stages independently. An agent ID string offers neither benefit, because it resolves to the latest version.